**Q: XML tags in Claude prompts: what's the basic rule?**

Wrap each part of your prompt in its own XML tag, and name the tag for what's inside it. An XML tag here is a label in angle brackets, placed around a piece of the prompt.

Take a Claude Platform app whose prompt holds instructions, an old returns policy and a new returns policy. That is three parts, so it gets three pairs of tags:

```text
<instructions>...</instructions>
<old_policy>...</old_policy>
<new_policy>...</new_policy>
```

The two halves of the rule do different jobs. Giving each part its own tag shows Claude where that part starts and ends, and the descriptive name tells Claude what the part is.